**Zomato MCP server: orders, tracking and payment**

The Zomato MCP server, which links Zomato's food ordering and delivery service to Claude, covers the later stages of an order as well as the browsing. According to its Claude marketplace listing, users can place food orders, track deliveries in real time, and pay securely with QR codes. The listing states that these steps all take place in one conversation with Claude.